Greta leads a web team whose plugin marketplace is declared inline (`"source": "settings"`) in the project's settings. Claude Code refuses its official-looking name, and she wants the plugins back. There are three steps, in order:

1. In each settings file that lists the marketplace under `extraKnownMarketplaces`, she gives the entry's key and its `source.name` one new plain-ASCII name that doesn't look official. If the marketplace came through the organization's managed settings, the administrator would do this.
2. She runs `claude plugin marketplace remove <old-name>`, or removes the old name in the **Marketplaces** tab in `/plugin`. This also uninstalls its plugins and deletes their data, options, and secrets where it can.
3. She starts Claude Code again in the project's folder, since this is a project's settings file, and installs the plugins from the renamed marketplace.